Hassan, a recruiter, has a Zoom token loaded, yet his meeting search through Claude is rejected with a message he doesn't recognize:

```
-32001 Invalid access token, does not contain scopes:[meeting:read:search]
```

The zoom-mcp runbook in the partner-built Zoom plugin (Anthropic's knowledge-work-plugins repository) covers this family of Zoom MCP errors. The brackets name the missing OAuth scope, a permission that the token lacks. The runbook lists four cases:

- `meeting:read:search`, the semantic-search scope: add it and mint a new user token.
- `meeting:read:assets`, the meeting-assets scope: add it and mint a new user token.
- `cloud_recording:read:list_user_recordings`, the recordings-list scope: add it.
- `cloud_recording:read:content`, the recording-content scope: add it.

Hassan's error matches the first case, so he adds `meeting:read:search` and mints a new user token.